The S&P Global Plugin, found in Anthropic's anthropics/financial-services repository, contains three skills: Tearsheets, Industry Transaction Summaries and Earnings Previews. They produce company profile documents, summaries of deal activity and previews of upcoming earnings reports, respectively. The plugin's README lists the same requirement under each of the three skills: a subscription to the S&P Global LLM-ready API.